`https://api.anthropic.com` is the address to which Safety Cases API (beta) code samples send Claude API credentials. A caller on Claude Platform on AWS or on Claude Models on Google Cloud (Anthropic managed) replaces both the credentials and the base URL with its own in every sample. After the swap, listing Safety Cases verifies the setup on either platform: a 200 response means the caller can list them, whether or not the list has entries.